Nobody at a piano-lesson scheduling startup remembers choosing any storage option, yet the Claude Console shows their assistant's workspace on a card labeled **Anthropic managed**. The founder asks the developer whether someone changed a setting.

A change isn't needed to explain it. On Claude Platform, **Anthropic managed** is the Console card for workspaces that use Anthropic-managed storage, which is storage that Anthropic runs. It is the default for the Claude models that require 30-day data retention. On this storage, Anthropic keeps encrypted copies of the workspace's prompts and responses. For that reason, a workspace on the **Anthropic managed** card isn't on Enterprise Frontier Safeguards (EFS), the beta offering for eligible organizations in which that encrypted data is written to a bucket in the customer's own cloud account. The developer can tell the founder that the card names who runs the storage.